**anthropics/claude-agent-sdk-demos**

`anthropics/claude-agent-sdk-demos` is a GitHub repository of example agents built with the Claude Agent SDK, located at https://github.com/anthropics/claude-agent-sdk-demos. Its contents are demo apps intended for local development. The Agent SDK they use is the library that gives Python and TypeScript applications the tools, agent loop, and context management that power Claude Code.